Older Claude API integrations may still send a beta header solely to cache prompts for an hour. That header ceased to be necessary on August 13, 2025, when Anthropic removed the requirement. The option concerned is the 1-hour cache duration of prompt caching, which from that date could be used with no beta header at all.